The monday.com plugin for Claude Cowork is operated through natural language, and its listing gives the instruction "Ask in plain language." Two of the listing's example requests concern status reporting. One is "What's overdue on my sprint board - show a status breakdown and flag any blockers". The other is "Summarize this week's activity on the Product board and flag anything that's stuck".